Overnight, with nobody at a keyboard, a scripted job runs Claude against a news-digest mailer to look for faster Claude API calls. Its author assumed that the multiple-choice prompts he sees in interactive sessions would appear here too.

Those prompts come from the `AskUserQuestion` tool, which may be unavailable, as in headless runs. A workflow that relies on it for decisions therefore needs a fallback. The claude-api skill's `latency-optimize` workflow has two: without the tool, Claude asks one short question at a time, and if the user said not to wait, Claude states its assumption and carries on.

Carrying on has limits. Nothing billed runs without a yes, though a budget the user named covers runs inside it. With the user away, the application's files stay untouched: changes are made and timed in a temporary copy of the project and returned as patch files.